A required parameter on a subagent tool can leave the main agent needing information that it has to ask the user for. That conflicts with a prompt forbidding it to answer users, which is the situation when the main agent is still a router because no subagent has been folded into it so far. The remedy is a single sentence allowing that request and nothing broader, written down in the variant's `change.md`. This exception belongs to step 4, "Keep a subagent, called as a tool", of the skill in Anthropic's single-agent-loop-kit.